A Ruby app for podcast producers has a tool that pulls episode transcripts for Claude. Its developer wants to alter the tool's output before Claude sees it and looks for a method that returns the results.

The Claude Ruby SDK's tool runner, a beta helper that runs tools and manages the conversation, provides no hook of that kind, and it appends results automatically. There is still a window for edits. By the time `runner.next_message` returns, the turn's tools have run and their results sit in the last entry of the runner's message list, not yet sent:

```ruby
message = runner.next_message
tool_results_message = runner.params[:messages].last
```

Change the `:tool_result` blocks in that entry's `:content` before the next request goes out, for example to transform the output or to add `cache_control` for prompt caching.